**Some Inference hooks requests have no `client` under `source`. Can I assume those are scripts?**

No. A `null` or absent `source.client` says only that the app isn't known, or that it isn't one of the listed kinds (`"mobile"`, `"desktop"`, `"web"`, `"cli"`, `"ide"`). Scripts can produce it, and so can connection tests and scheduled runs. It can also happen for any app, a mobile app included, so a person on a phone may be behind such a request.

Your AI security server, the service that returns allow or deny verdicts for a Claude Enterprise organization, needs an explicit default policy for this case. Apply the same default to a `client` value you don't recognize, and read the key defensively, since it can be missing altogether.